**Keeping a synced plugin off in Cowork started from a claude.ai chat**

If you want a claude.ai plugin to stay inactive in a cloud Cowork session that you launched from a claude.ai chat, switch it off for your account on claude.ai, unless it is one your organization requires. Relying on the plugin's default won't work in this setting: while loading synced plugins for such a session, Claude Code disregards `defaultEnabled: false`.